**Q: BoldTrail BackOffice plugin for Claude: which tools create or delete records?**

The Claude marketplace listing for BoldTrail BackOffice, a plugin for real estate transactions and back-office tasks, includes these tools for creating and deleting records:

- Transactions: `create_transaction`, `create_incoming_transaction` and `delete_transaction`
- Buyer offers: `create_buyer_offer` and `delete_buyer_offer`
- Contacts: `create_contact` and `delete_contact`
- Users: `create_user`

Transactions, buyer offers and contacts each appear with both a create tool and a delete tool. Transactions have two create tools, since `create_incoming_transaction` is listed separately from `create_transaction`.